**When joining group members to sessions, can I always match `user_id` against `user.id` on the session?**

For two kinds of session, yes. In the Compliance API, a group member's `user_id` equals `user.id` on local session objects and on remote session objects that a user owns. It is also the same `user_...` identifier that the Activity Feed, the chat list and the remote session list accept.

Agent-owned remote sessions are the exception. On those, a human's ID appears in `started_by_user.id` instead, and only when one was recorded. Your join should use that field for agent-owned sessions and allow for sessions that have no human ID to match.